`thinking.display` is the setting to check first when a Claude Fable 5.2 agent appears silent through a long run of tool calls. The model's updates between tool calls arrive as progress-update `thinking` blocks, which say what it found and what it is doing next. At the default value, `"omitted"`, the text of those blocks is empty. A client that renders only `text` blocks therefore shows none of them, so confirm that the updates reach your client.